**Our serializer drops null keys and turns empty strings into null. Safe for transparency log leaves?**

Both behaviors can break the hash. For the Access Transparency transparency log (beta, Claude's Compliance API), a required field always appears in the leaf's canonical JSON. If the Activity Feed event leaves the field out, or serves it as `null`, the leaf holds that key with the value `null`. Dropping the key produces different bytes.

An empty string is a separate value from `null` and stays an empty string. So a served event with no `workspace_id` and one with `"workspace_id": null` both give `"workspace_id":null`, while a served `""` gives `"workspace_id":""`. This rule covers required fields only. Optional fields such as `user_profile_id` are never `null` in a leaf.